A request that mentions "pro forma EPS", "deal impact analysis" or "merger consequences" uses wording that one investment-banking skill is set up to respond to. The same holds for "accretion dilution", "M&A model" and "merger model". These six phrases are the declared triggers of merger-model, the skill in Anthropic's GitHub repository anthropics/financial-services that analyzes how an acquisition affects the acquirer's earnings per share (EPS).